**I add a second repo to my Claude Code session with `--add-dir` and have `CLAUDE_CODE_ADDITIONAL_DIRECTORIES_CLAUDE_MD` set. That repo only has an AGENTS.md. Shouldn't it load the way a CLAUDE.md would?**

It doesn't, and this is one of the places where the two files differ. While `CLAUDE_CODE_ADDITIONAL_DIRECTORIES_CLAUDE_MD` is set, Claude Code loads the `CLAUDE.md` of a directory that you add with `--add-dir`. The same directory's `AGENTS.md` is not loaded through **Project instructions**, the `/config` setting (v2.1.277 or later) that chooses which instruction files Claude reads. So an added directory with a `CLAUDE.md` contributes its instructions, while your second repo's `AGENTS.md` stays out of the session.